**Getting skills loaded in a bare Claude Code run**

Skills can still be loaded when Claude Code runs with `--bare`, the mode that skips configuration auto-discovery, provided that they sit in the `.claude/skills/` folder of a directory you name explicitly. The flag for naming it is `--add-dir`. Custom commands and agents from that same directory don't come along, because bare mode passes over its `.claude/commands/` and `.claude/agents/` folders. Bare mode also withholds the list of available skills from Claude.